**Self-test: `max_tokens: 0` on the Claude API**

A `max_tokens: 0` request pre-warms the prompt cache: the API runs prefill, stores the prefix at the `cache_control` breakpoint and returns empty content. Try each question before reading its answer.

**1. Name everything that turns such a request into an `invalid_request_error`.**
There are five causes: `stream: true`; `thinking.type: "enabled"`; `output_config.format`; a `tool_choice` that forces tool use, either `{"type":"tool"}` or `{"type":"any"}`; and sending the request as part of a Message Batches request.

**2. A service on Claude Mythos Preview sends `thinking.type: "enabled"` successfully. Can its warm-up send the same setting?**
No. Claude Mythos Preview, along with Claude 4.6 and earlier models, accepts this extended thinking setting, and no other model does. Acceptance by the model does not lift the restriction: the setting and `max_tokens: 0` cannot appear together.

**3. Users of an interactive tool arrive in bursts about 40 minutes apart. How can the team avoid a warm-up every 5 minutes?**
By switching to the 1-hour TTL with `ttl: "1h"`. The default cache needs a re-warm at least every 5 minutes across idle gaps, while the longer TTL allows re-warms to be spaced further apart.

**4. Apart from billing, why is `max_tokens: 0` preferable to the older `max_tokens: 1` approach?**
Its purpose cannot be misread. A request for one token looks like a generation call with a very small limit and leaves a reply to discard. A request for zero tokens states that the only goal is the cache write, and no reply is produced.